`session.status_idle` normally follows a tool call that evaluated to `ask` in Claude Managed Agents: the session goes idle and waits for the client's `user.tool_confirmation`, the event that allows or denies the call. An idle caused by waiting on the client has a `stop_reason.type` of `requires_action`, so it does not mark the end of the turn. Async tools are the exception. With them only the individual call waits for the decision, and the idle might not come at all.